A travel company's itinerary agent needs the same flight-search helper on every trip, yet each trip also raises odd one-off jobs, such as comparing ferry timetables. Mateo has been saving a new agent for each oddity, and the list has grown cluttered.

Enabled `subagents` in a `multiagent_20261001` configuration of Claude Managed Agents (beta) suit both kinds of work. The agent can spawn session threads, and each thread runs one of two things. A predefined agent is a saved agent listed in `predefined_agents`. An inline agent is one the agent defines at the moment it spawns the thread, and it isn't saved.

```json
"multiagent": {
  "type": "multiagent_20261001",
  "subagents": {
    "type": "enabled",
    "predefined_agents": ["FLIGHT_SEARCH_AGENT_ID"],
    "inline_agents": {"type": "enabled"}
  }
}
```

Mateo inserts his real agent ID and calls `POST /v1/agents` with `anthropic-beta: managed-agents-2026-04-01`.